**I thought the point of deferring tools was that I could leave their definitions out of the request. Now the Claude API returns a 400 about a tool reference not being found. What did I misunderstand?**

Deferring controls what enters Claude's context window, not what you send. The message "Tool reference 'unknown_tool' not found in available tools" appears when a `tool_reference`, the block that tool search uses to point to a discovered tool, names something absent from your `tools` array. Give every tool that could be discovered a complete definition there:

```json
{
  "name": "my_tool",
  "description": "Full description here",
  "input_schema": {
    "type": "object"
  },
  "defer_loading": true
}
```

The API needs that definition server-side to expand the reference.